**For brainstorming I crank `temperature` to 1.5. Will Claude get even more random if I pass that through the OpenAI SDK?**

No, 1.5 is treated as 1. In Claude's OpenAI SDK compatibility layer, `temperature` runs from 0 to 1 inclusive, and anything higher is capped at 1. The low end depends on the model. On Claude 4.7 and later models and Claude Mythos Preview, every value below 1 returns a 400 error, so omit the field for them. An earlier model such as Claude Sonnet 4.6 isn't covered by that restriction and takes the 0 to 1 range. One more trap: a request that sets `temperature` together with `top_p` returns a 400 error as well.